**Decision guide: matching a task to a skill in the Form.io plugin**

The Form.io plugin for Claude, listed in the Claude marketplace, contains several skills, each devoted to a part of working with Form.io. Four questions separate four of them.

**Is the task a whole application, or a new feature for one?** That is the territory of formio-application, the plugin's default "build me an app" orchestrator. It starts from an idea in plain language and builds a new application backed by a Form.io project, or it adds a feature to an existing app.

**Is it about what happens on the server side?** Form.io actions are the server-side behavior layer behind email notifications, authentication, webhooks, role assignment and form-to-form saves. The formio-actions skill is the deep reference for configuring them.

**Does it concern an API endpoint?** The formio-api skill is a comprehensive Form.io API reference. It covers every endpoint in the Form.io API Postman collection, across four scopes:

1. platform admin
2. project admin
3. runtime/end-user
4. PDF

**Does a form need to appear inside an Angular application?** The formio-angular-form skill covers embedding one with the `<formio>` component from `@formio/angular`. Questions about mounting the form, about the component's event surface, about the live `Webform` instance, or about change detection with zone.js or without it (zoneless) fall within this skill.